`tools` on a Claude Managed Agents coordinator (beta) declares what the coordinator itself can use, and it is a separate field from `multiagent`, which declares whom it delegates to. The Python value below gives the coordinator the agent toolset, `agent_toolset_20260401`, with an `auto` permission policy as the default and with `web_fetch` and `web_search` both turned off.

```python
tools=[{"type": "agent_toolset_20260401",
        "default_config": {"permission_policy": {"type": "auto"}},
        "configs": [{"name": n, "enabled": False} for n in ("web_fetch", "web_search")]}],
```